**Q: Two of our URLs contain an `@` after the hostname: a credential profile's `base_url` and the `issuer_url`. Same fix for both? Upgrading self-hosted Claude Managed Agents from 0.16.0.**

Different fixes, though either URL left as it is keeps the server from starting after an upgrade from 0.16.0 or earlier.

For the credential profile's `base_url`, write the `@` as `%40`. The same encoding is the fix in the server's `ANTHROPIC_BASE_URL` and in an AWS endpoint. For example, a path segment like `/team@prod` becomes `/team%40prod`.

For the `issuer_url`, the fix isn't encoding. Ask your identity provider for an address that has no `@` after the host, and use that. Since this depends on another party, request it ahead of your maintenance window.